A two-letter `OK` is a sufficient reply to a click or typed text in Claude computer use (`computer_toolset_20260801`) on the Messages API. A request for the pointer's location is also answered in text, but with coordinates; that member tool is `cursor_position`. Pictures are required in two cases, returned as a `content` block such as `{"type": "image", "source": {"type": "base64", "media_type": "image/png", "data": "..."}}`. Those two cases are the `screenshot` and `zoom` members.